# Design note: a coordinator agent on Amazon Bedrock

**Goal.** One agent in Claude Managed Agents on Amazon Bedrock should split a research job among specialist agents.

**Topology.** The beta Create Agent endpoint configures this with the `multiagent` field. Amazon Bedrock accepts only `type: "coordinator"` and returns a 400 error for any other type. Under this topology, the session's primary thread orchestrates the work by spawning session threads, and each thread runs an agent taken from the `agents` roster.

```json
{
  "execution_identity": {"type": "aws_role", "role_arn": "<role ARN>"},
  "model": {"id": "us.anthropic.claude-sonnet-5-5", "effort": {"type": "high"}},
  "name": "Research lead",
  "multiagent": {
    "type": "coordinator",
    "agents": ["<reader agent ID>", "<writer agent ID>", {"type": "self"}]
  }
}
```

**Roster forms.** A roster holds 1 to 20 entries. A plain agent ID string uses that agent's most recent version, while a `{"type":"agent","id","version"}` reference selects a specific version. The entry `{"type":"self"}` allows recursive self-invocation and may appear once at most.

**Consequences for the design.**

- The specialists are created first, because referenced agents must exist and must not be archived.
- The specialists leave `multiagent` unset, since the depth limit is 1.
- Every entry resolves to a distinct agent, after `self` and string forms are resolved.
- Agent names must differ by more than letter case, so "Writer" and "writer" cannot share a roster.

**Effort.** The coordinator sets `effort`, which controls how hard Claude works on each inference call; the bare string `"high"` is the other accepted spelling. Without it, the model's default level would apply if the model has one. A later update that resends the stored model ID and omits `effort` preserves the stored level, if the model still accepts it.